**Editing headers or choosing a refusal status in srt's proxy**

Programs embedding the Anthropic Sandbox Runtime (srt) can do more than let a request through or block it. A blocked request gets 403 unless the deny decision picks another status, while an allowed one can have headers dropped with `removeHeaders`, set with `setHeaders`, and its response watched by an `onResponse` observer. These decisions come from the `network.filterRequest` callback. The rewriting options around it are fixed at proxy start, and `updateConfig` has no effect on them.